**Can one subagent run on a different model?**

Q: Python Agent SDK. Want a per-subagent model. Do I need the full model ID?

A: An alias is enough. The optional `model` field on `AgentDefinition`, the dataclass in `claude-agent-sdk` that configures a subagent, overrides the model for that one agent. It accepts an alias such as `"sonnet"`, `"opus"`, `"haiku"` or `"inherit"`, and a full model ID works as well.

```python
from claude_agent_sdk import AgentDefinition

agent = AgentDefinition(
    description="Reviews code changes",
    prompt="You are a code reviewer.",
    model="haiku",
)
```

Leave the field out and Claude Code chooses the model for you, following its subagent model order. Set `model` explicitly when you want to decide the model for that agent yourself.